A single worker's report of an obstruction does not kill a line of attack in `/math-proof:siege`. Neither does an unsuccessful search within one ansatz or candidate, nor a finding that the route covers just part of the goal. Each of these eliminates only the candidate, and the judge's summary lists the route among the open gaps with the label 'set aside, not refuted', so that it can be attacked again. Declaring a route dead requires a precise REFUTED statement and the file that refuted it. The math-proof plugin's skill calls this rule Dead ends.